**`CLAUDE_CODE_DISABLE_NONESSENTIAL_TRAFFIC`**

`CLAUDE_CODE_DISABLE_NONESSENTIAL_TRAFFIC` is a Claude Code environment variable that opts out of all non-essential traffic at once, session quality surveys included. Two things are outside its reach. The WebFetch domain safety check, which sends a hostname to `api.anthropic.com` before a fetch, is turned off with the `skipWebFetchPreflight` setting. Auto-install of the official plugin marketplace is turned off with `CLAUDE_CODE_DISABLE_OFFICIAL_MARKETPLACE_AUTOINSTALL`. Setting the variable also disables feature-flag evaluation, which can make Remote Control unavailable.